**Kiwi.com connector for Claude**

The Kiwi.com connector is a listing in the Claude marketplace that brings flight search directly into Claude. Its listing carries the tagline "Search flights in Claude" and offers an "Add to Claude" button. According to the listing, the connector works with both Claude and Claude Desktop, so flight search is available in either of them.